**Q: A colleague mentioned there's something called Terraform in the Claude plugin marketplace. Am I right that it's meant for infrastructure-as-code work?**

Yes. Terraform is a plugin listed in the Claude plugin marketplace on claude.com, and its listing aims it at Infrastructure as Code development, abbreviated IaC. The listing describes the plugin in terms of the Terraform MCP Server, which it says "provides seamless integration with Terraform ecosystem." According to the same description, that integration enables advanced automation and interaction capabilities for IaC development. Those phrases are the listing's own claims about the Terraform plugin, and they name two things it offers: a connection to the Terraform ecosystem, and automation and interaction features for people developing infrastructure as code.